**Splitting an image into chunks for Claude**

Splitting an image into chunks is the way the Claude Cookbook vision notebook (published May 8, 2024) handles a really large image, with a long receipt as its example. The picture is divided into pieces, and each piece is fed to Claude as its own `image` content block within the same Messages API `user` message. This relies on Claude's ability to accept and reason over multiple images at once; the notebook demonstrates it with `claude-opus-5-5` and a receipt cut into two parts.